Someone reading a decision log may want to check a line against the original discussion. That check takes a single click when each item carries a link to its origin, whether a permalink to the chat thread or the email chain kept in the Decisions folder. In Claude Cowork, you get this by asking in the decision-log prompt for "links back to the source messages".